**I've seen both 99% and 99.9% quoted for L'Oréal's accuracy with Claude, and now I'm confused. Which one is it?**

Both numbers appear in the Claude Platform case study on L'Oréal. Its summary says the company achieved 99.9% accuracy on conversational analytics applications, while its outcome discussion says L'Oréal reaches 99% accuracy scores on them. The baseline is the same in both places: 90% with previous GenAI approaches. Conversational analytics here means employees asking data questions in natural language and getting insights back. According to the case study, the improvement was building trust and confidence among employees to adopt the new capabilities at scale.